**Q: Several of my requests to Claude ask about the same contract PDF. Must the C# code send the whole document inside every request?**

No. The Files API in Anthropic's C# SDK stores the document once and gives you an ID to point at. `client.Files.Upload` returns a `FileMetadata` object, and its `ID` is what a Messages request refers to. Put that value in the `FileID` property of a `FileDocumentSource`, and make that the `Source` of a `DocumentBlockParam` in the user message's content:

```csharp
FileMetadata meta = await client.Files.Upload(new FileUploadParams
{
    File = new BinaryContent
    {
        Stream = File.OpenRead("contract.pdf"),
        FileName = "contract.pdf",
        ContentType = new("application/pdf"),
    },
});

var block = new DocumentBlockParam { Source = new FileDocumentSource { FileID = meta.ID } };
```

Here `client` is an `AnthropicClient`. `client.Files` takes no beta header and needs SDK 12.41.0 or later. If the upload was given an expiry and it has passed, the message fails.